**One digest covering both proxy and setup**

An inventory of a Claude Enterprise MCP tunnel on release 3.0.0 (December 15, 2026) needs only one image entry for the proxy and the setup component together, because a single image did both jobs. The digest to record for that entry is `sha256:c146ff0fe686494319ef97252d598165e0ae04f75ab0be15b1639bb4db176593`. It belonged to version `v1.0.0` of the image named `tunnel-gateway`.